**Claude Code's managed settings in Claude Enterprise**

Claude Code's managed settings hold the boundaries that apply to Claude Code in a Claude Enterprise organization: which files, commands and network destinations it can reach for each group. The platform or engineering lead who knows each team's repositories usually writes them. Claude Code needs this configuration because it runs inside the engineering environment, and the other surfaces (places where members use Claude) have no equivalent. The access grant itself is the standard one: on for the organization, then attached to the roles of the groups that use it.